**Q: Where does the async tools setting live in Claude Managed Agents? I want only some of my runs to use it.**

It's a per-session choice, which suits your case. You turn async tools on for one session at the moment you create it, by including this field in the create request:

```json
"async_tools": {"type": "enabled"}
```

The value is an object with a `type` of `"enabled"`. Set it on the sessions where the agent should keep working and answering messages while its tool calls run, and leave it off the others. Async tools are in beta on select models, so the request also needs the beta header `managed-agents-2026-04-01`.